Ten turns and 300 seconds are what a run gets by default when Claude Code's `claude plugin eval` tests a plugin against a case. Some tasks need more, and their runs time out or stop at the turn cap. Both limits are adjustable in the case itself: increase `max_turns` to allow additional turns, and increase `timeout_seconds` to allow additional time.